`entra_sso=1` is a manifest setting for the Claude Office add-in. In the direct cloud setup run by Anthropic's `claude-for-msft-365-install` plugin, it is required for the Bedrock path and for per-user config, meaning a bootstrap endpoint or extension attributes. The add-in acquires the user's Entra ID token in order to authenticate those flows, which is why the setting has to be present in the manifest.

```
entra_sso=1
```